Priya leads customer support at a small software company. Several times a day she opens a customer's complaint, pastes it into a new message for the engineers, guesses how urgent it is and retypes the steps that trigger the problem. She wants one button for all of it.

The email-agent demo in the `anthropics/claude-agent-sdk-demos` repository covers this with actions: specific operations that a user triggers with one click in the chat interface. Its Actions Specification (v2) includes an example TypeScript template named "Forward Bug Reports to Engineering", with the id `forward_bugs_to_engineering` and the icon 🐛, located at `agent/custom_scripts/actions/forward-bugs-to-engineering.ts`. It forwards customer bug reports to the engineering team with a priority assessment and reproduction steps. The chat agent instantiates the template with precise parameters during conversation, so Priya clicks an action whose values are already filled in.